**Q: Am I right that in Anthropic's social-content-engine skill the posting calendar is meant to carry over between sessions, rather than being thrown away after each batch?**

Yes. The social-content-engine skill, part of Anthropic's small-business plugin, treats the content calendar as its durable artifact. Its gotchas file says the calendar "is the reason this is a content operation and not a campaign generator." The file also warns about what happens when each run starts from a blank calendar: the owner has to re-approve dates they already approved, and posts scheduled the previous month quietly get duplicated or dropped. In its bad example, a fresh 30-day calendar built from scratch ends up with two rows colliding with posts already scheduled in HubSpot.